To make the lookup step run every time in a Python app that feeds `search_result` blocks (citable content) to claude-opus-5, the first `client.messages.create` call in the Claude Messages API forces a custom tool named `search_knowledge_base`. The argument that does this is `tool_choice`:

```python
tool_choice={
    "type": "tool",
    "name": "search_knowledge_base",
    "disable_parallel_tool_use": True,
}
```

The search terms then arrive in a `tool_use` block whose position is not guaranteed to be first, so the app iterates to locate it and passes its query to its own search function:

```python
for block in response.content:
    if block.type == "tool_use":
        query = block.input["query"]
```